**Finding where a Claude Tag workspace's reply mode comes from**

Six settings levels can be named as the origin of a `reply_mode` value when a connected Slack workspace is read through the Anthropic Terraform provider (public beta): `default`, `slack_channel`, `slack_default`, `slack_grid_channel`, `slack_parent_channel` and `slack_workspace`. These six are the nested members of one read-only attribute, `sources.reply_mode`, on the `anthropic_beta_claude_tag_slack_workspace` data source. With `include_inherited` set to `true`, `settings` holds what applies once the organization's Slack defaults are taken into account, and each member of `sources` names the level behind a value.

```hcl
data "anthropic_beta_claude_tag_slack_workspace" "example" {
  find_one_by = {
    slack_workspace_id = "T0123ABCD"
  }
  include_inherited = true
}
```